A skill that reads Gmail can go wrong in three ways that Anthropic's Small Business plugin warns about: searching a label by its ID and getting an empty list, counting automated mail as though people had sent it, and copying an authentication code out of a message. The results are confidently wrong reports or leaked material. These three traps are written up in the file `small-business/shared/gmail-inbox-traps.md`, part of the anthropics/knowledge-work-plugins repository on GitHub.